**Check and mark your end customers** is the stage of the Amazon Bedrock zero data retention (ZDR) setup that settles which of your company's customers get ZDR on Claude. You get the list of eligible end customers, mark each of them, and move the traffic of all the others out of the AWS account. This work precedes opting in. Anthropic's approval doesn't replace it, because that approval concerns the AWS account and tells you nothing about whether any end customer is eligible.